Leila administers software for a publishing house of several hundred people. She wants one common place where staff can ask Claude about company knowledge, and she does not want to invite every employee by hand.

Claude's enterprise search, announced by Anthropic on October 16, 2025, is delivered in that form. It is a dedicated, shared project that is personalized with the company's name. The project includes custom prompts that help Claude search effectively across the company's tools, along with simple setup steps for connecting essential work apps. Access is automatic: everyone in the organization gets the project once an admin sets it up and connects the essential tools. Leila's work is therefore to set up the project and connect the apps, after which her colleagues can use it.